# Deployment Plan Review: Claude Desktop on 3P with Amazon Bedrock

Claude Desktop on third-party (3P) routes model inference through a provider that the organization configures. This review examines five statements from a draft rollout plan that uses Amazon Bedrock.

**"Amazon Bedrock governs data handling at the endpoint."** Correct. Handling depends on the configured provider. Had the plan chosen Google Cloud's Agent Platform, Google Cloud would govern it instead.

**"Requests go straight from laptops to our regional endpoint."** Correct. On Bedrock and on the Agent Platform, inference requests go directly from the user's machine to the configured regional endpoint. The plan should add that conversation data also goes to local disk and, optionally, to the organization's OpenTelemetry collector.

**"Claude Platform on AWS is interchangeable with Bedrock."** Incorrect. An organization that needs AWS as the sole data processor should use Amazon Bedrock.

**"One MDM profile covers our EU and UK offices."** Revise this. Multi-region organizations should deploy a separate MDM configuration profile per geography, so that each user group calls an endpoint in its own region. Both Bedrock and the Agent Platform offer Claude models in the EU, UK, and Asia/Pacific regions, and each provider's model-availability documentation holds the current list.

**"The app never contacts Anthropic."** Incorrect. With these two providers, inference runs in the organization's cloud tenant, inside whatever compliance boundary the provider and region give, which matters for public sector and highly regulated environments. The desktop application also connects to Anthropic-operated hosts, however. Those connections can be turned off, but some can remain for the standard installer's downloads, the Enterprise Admin Console, and optional features.